The Zoom Meeting SDK for React Native is built from three parts, according to the `zoom-meeting-sdk-react-native` skill in the partner-built Zoom plugin in anthropics/knowledge-work-plugins. There is a JS (JavaScript) wrapper, a native bridge, and the iOS/Android SDK layers. The skill covers this structure in its Architecture document at `concepts/architecture.md`, and it keeps notes on the bridge's behavior differences and gotchas in `references/native-bridge-notes.md`.